`/research` is the command in the Customer Support plugin for Claude that looks up answers across the tools a user has connected. The plugin, which is listed in the Claude marketplace as a support co-pilot, researches customer questions across multiple sources, and this is the command for that lookup work.

```
/research
```